Retrieval quality and answer accuracy are measured independently at Level 2 of the Claude Cookbook's RAG (retrieval augmented generation) guide from July 2, 2024. Precision, recall, F1 and MRR (mean reciprocal rank) come from `evaluate_retrieval(retrieve_level_two, eval_data, level_two_db)`. Accuracy of the final answers comes from `evaluate_end_to_end(answer_query_level_two, level_two_db, eval_data)`, which takes the database before the evaluation data rather than after it. Both Python calls run against the same object, built with `SummaryIndexedVectorDB("anthropic_docs_v2")`, filled by `load_data("data/anthropic_summary_indexed_docs.json")` and named `level_two_db`.